On a machine that has no managed settings, a Claude Code user who wants `/login` to open on a Claude apps gateway can arrange it in their own user settings, as of version 2.1.295. Two keys do the job. One is `forceLoginGatewayUrl`, and the other is `forceLoginMethod` with the value `"gateway"`.